**`org_uuid` and `compartment_uuid` in an AWS KMS policy for CMEK**

`org_uuid` and `compartment_uuid` are key policy conditions that affect whether Anthropic can verify a customer-managed encryption key (CMEK) held in AWS KMS. The `org_uuid` condition must list your Anthropic organization ID as the UUID alone, without the `org_` prefix. A `compartment_uuid` condition must list the compartment ID of each workspace the key is attached to. A wrong organization ID or a missing workspace causes verification to fail.